Fifteen tools are available to Claude for working with one e-commerce ERP. Four have "report" in the name: `list_reports`, `get_report_schema`, `execute_report` and `get_report_page`. Another four mention models: `list_models`, `get_model_schema`, `get_model_rest_api_docs` and `get_model_jsonrpc_api_docs`. Three refer to tables or the warehouse: `discover_tables`, `get_table_schema` and `query_data_warehouse`. The remaining four are `search`, `fetch`, `rpc` and `search_fulfil_docs`. Together they make up the tool set of the Fulfil connector in the Claude marketplace.